Amara's data pipeline reads one environment variable that packs a username, a password, and a hostname into a single URL. She had Claude Code replace it with a placeholder in the sandbox, and her loader script crashed because the value no longer looked like a URL.

That follows from the default in Claude Code's `sandbox.credentials.envVars` setting: a `mask` entry without `extract` or `decode` replaces the entire value with one sentinel. The `extract` field narrows this. It is a regular expression with at least one capturing group, and Claude Code masks only the text captured by group 1 of each match, so the rest of the value stays parseable.

```json
{ "name": "WAREHOUSE_URL", "mode": "mask", "extract": "://[^:]+:([^@]+)@" }
```

An environment variable entry can't combine `extract` with `decode`, the field for JSON Web Tokens. By default, a pattern that matches nothing passes the variable through unmasked.